Hannah is tracking a vendor migration in one long Slack thread and asked Claude, from inside that thread, for a daily status check. The updates now appear in the main channel, where the whole department sees them out of context.

In Claude Tag, a routine (standing work that runs on a schedule) set up from inside a thread usually reports back in that thread each time it runs. If its results start posting at the channel's top level instead, the fix is to disable the routine and set it up again from the thread where the results belong.

To keep results in the thread, Hannah asks for that in the new setup message, sent as a reply in the migration thread:

```text
@Claude every weekday at 9am Eastern, check the tickets linked in this thread and report back in this thread.
```